The "Import" option opens Claude's memory import flow, which brings in memories from another AI provider. In the new memory experience it is found at Settings > Your Claude, or at Settings > Memory in the older Settings layout. Once opened, the flow displays Anthropic's recommended export prompt, meant for the previous AI service, along with a text box where the results are pasted. Memory imports are experimental and work on the web and Claude Desktop.